**Worst case, someone tricks Claude while it's running code for one of our employees. What data is actually exposed?**

The exposure is bounded by what Claude can reach in that conversation. In code execution and file creation, Claude can only be tricked into leaking data it has access to through an individual user's prompt, project, artifacts or activated connections. Those four routes are therefore what Team and Enterprise owners should consider when judging the risk. Disabling network access prevents code in the sandbox from sending data out, but connectors and artifacts can still send data, so evaluate MCP (Model Context Protocol) configurations and artifact sharing settings separately.